To let traders run their desk's standard analyses and receive a notebook and charts produced by Claude, a firm gives them a tool inside a sandbox, equipped with skills covering those analyses. The tool is Claude Code or a lightweight agent app. Anthropic describes this arrangement in its guide "The AI Investment Firm", under the use case of running trader analyses in a sandbox.